Seven tool names ending in `_calculator` cover real estate deal analysis in Claude: `rental_calculator`, `brrrr_calculator`, `flip_calculator`, `wholesale_calculator`, `rehab_estimator_calculator`, `mortgage_calculator` and `seventy_percent_rule_calculator`. Two further tools, `search` and `health_check`, bring the total to nine. Together they form the tool list of BiggerPockets, a plugin in the Claude marketplace for underwriting real estate deals and searching BiggerPockets' investing library.